**Q: Long job using server tools stopped partway with `pause_turn`. How do I get Claude going again?**

Send the assistant content from that response back to the API, and Claude continues. In the Claude Messages API, `stop_reason` is the response field that explains why generation ended, and the value `pause_turn` means a server-tool loop reached its iteration limit. It comes on a successful response, so it is not an error about your request.

There is one case where these steps don't apply. If the request enables Resumable Messages, a beta feature in which one turn can span several requests, handle `pause_turn` with the Resumable Messages procedure instead.